The tres-report-advisor skill belongs to the official TRES Finance plugin for Claude Code, a plugin covering blockchain accounting workflows, ledger management and transaction analysis. Its job is to recommend the right TRES report. The skill carries a report catalog that describes itself as a complete reference for all 18 TRES Finance reports. For every report, the catalog's entry lists the API type, the Excel tabs, the key columns, the primary use cases and cross-references to related reports.